**Linking errors and the one-connection rule in Claude Platform OAuth linked billing**

Linked billing is a beta feature of Claude Platform OAuth on the Claude API. Its beta header is `user-profiles-billing-2026-10-01`, and only requests that send `billing_policy` have to carry it. Because this is prerelease software, endpoints, parameters and behavior can change during the beta, and it might not be suitable for production use.

Two services report errors, each at its own stage. While a customer is being linked, errors come from `auth.claude.com`. While a customer is being billed, they come from the Claude API. A linking error reaches the app either on its redirect URI or in the response to the code exchange, and in each case no connection is made.

A *connection* is the record that ties a customer's Claude organization to one of the app's user profiles. It is limited on both sides. A customer organization can hold only one connection to a given app at a time, and each of the app's user profiles can hold only one connection at a time too.

The error `user_profile_already_linked` reports a conflict with either half of that rule, and the opening words of `error_description` identify which half:

| `error_description` starts with | Meaning |
| --- | --- |
| `This organization already has an active connection` | The organization is already connected through a different profile of the same app. |
| `This user profile already has an active connection` | The profile that the app sent is already connected to a different organization. |

Since the error code is identical in both situations, an app that records only the code loses the information it needs to pick a fix. Storing `error_description` alongside it keeps the two cases apart.